**Keeping settings safe before removing a Claude Code configuration**

Make a copy of the settings first whenever you plan to remove one group's Claude Code managed settings from the claude.ai console on an Enterprise plan. There is no way to get the configuration back afterward. The same caution holds for the configuration that serves members who match no group configuration. Restoring from the version menu is not a fallback here, because a deleted group configuration or a deleted catch-all can't be restored.